**Is there a way to get Rystad Energy research into Claude?**

Yes. Ask Analytics is a connector listed on the Claude marketplace that links Claude to Rystad Energy's analytics library. A connector gives Claude access to an outside service, and this one lets Claude search Rystad's library and bring its latest research, insights and data commentary into the conversation. The marketplace listing offers an "Add to Claude" option for setting it up. Access depends on holding an active Rystad Energy subscription with the Ask Analytics entitlement.